**Threat modeling by the MCP Security Interest Group**

The MCP Security Interest Group develops and maintains a threat model for the Model Context Protocol (MCP): a shared, layered view of its attack surfaces. The model spans five areas, which are admission and identity, caller governance, runtime behavior, interception and enforcement, and auditability. Its purpose is to give individual proposals a common frame of reference.